EFS offboarding on Amazon Bedrock, the removal of an end customer from Enterprise Frontier Safeguards, applies when that customer leaves EFS or loses approval. The platform does two things in order. First it begins sending the customer's Claude requests without a project. Then it disables the project's enrollment by running `aws bedrock put-trusted-access-program-project-enrollment` with `--opt-in disabled`. Requests that name the project after that point can fail with a 400 error. Once EFS is gone, the customer's retained requests are stored and reviewed by Amazon.